Someone following an eval hill-climbing loop on a Claude-powered app has three top-level files to consult in `.claude/hillclimb/<flow>/`. For a current executive summary, written by a model and refreshed once each round ends, the file is `narrative.md`. For an explanation of each metric's meaning, in free-form markdown that the full viewer displays, it is `metrics.md`. The state of the loop and the configuration of the report are stored together in `_state.json`.